**An upload was blocked, yet the server logged nothing (Inference hooks)**

A member's upload can be refused or accepted while the Claude Enterprise organization's AI security server receives no request about it. An oversize file is one example of a refusal without a request, and a file outside file check coverage is one example of a file passing without one. File checks are in beta. A further case arises when Anthropic has to send the file's content and is unable to read it: the server gets no file frame, and the decision falls to the Inference hooks setting called **Failure handling**.